**Where do quotes made with MGT Quoting end up? I'm hoping they show in the agent portal.**

Your hope is right. Quotes that you create with the MGT Quoting plugin in Claude are saved to your MGT agency account. Because they live in that account, you can pick them up in the MGT agent portal. An agent could, for example, build a quote for MGT small-business commercial insurance in a conversation with Claude and later open the MGT agent portal to continue with that same quote, without re-entering it there.